Two developers at an agency work for the same customer in Claude Desktop on 3P. Ana's Code sessions show up under the customer in the cost dashboard. Jonas works on a remote build server, and his sessions don't.

The difference comes from how usage tags (beta), the cost labels that administrators define and users fill in, pass from projects to Code sessions. Ana's session runs on her own computer in a folder that belongs to one project with tags, so the attribute, such as `claude.project.client`, is also on the session's telemetry. Once that project is archived, it gives no tags.

A Code session over SSH or in WSL gets only its own tags. Jonas therefore tags the session itself, in the **+** menu under **Tags**, if his administrator allows tags on sessions. That needs Claude Desktop 19.28495.1 or later, and a Code session's tags can't be changed after it starts.